A developer adapting Anthropic's teacher skills reviews a test conversation. The lesson materials had already been retrieved, and she wonders whether a separate standards lookup could be skipped to save a step.

The k12-lesson-differentiation skill in anthropics/k12-teacher-skills rules that out. Its Step 2, "Ground in standards," depends on whether the Learning Commons Knowledge Graph, a connector that gives Claude access to academic standards, is available. If it is connected, Claude is told to follow the subject's section in `references/learning-commons-kg.md` and to make the calls before drafting. The skill labels not calling it when connected a critical failure. That holds no matter how the source lesson was obtained, whether uploaded, linked, already in the chat or retrieved by name, because retrieving the lesson never satisfies this step.